Investment Highlights is Tab 8, the last tab in the standard workbook of datapack-builder, a skill in Anthropic's Investment Banking plugin. It is a narrative summary of the key investment thesis points. The tab contains a detailed writeup of competitive strengths, growth opportunities and strategic initiatives, risk factors and mitigation strategies, a management assessment and track record, and an investment thesis summary. Its format is clear headers, bullet points and concise paragraphs.